A rule that lets the tunnel stack pass without credentials is the preferred answer when the network forward proxy in front of a Claude Enterprise MCP tunnel asks for them. Helm installs have a specific reason not to embed credentials in the proxy's address: the value gets stored in the Helm history and in the pod spec. On Helm, write an address with no credentials, such as `http://proxy.example.corp:3128`, into `HTTPS_PROXY`.